An error handler that watches only for 429 will miss a case when an application moves Claude Opus 5.6 or Claude Sonnet 5.6 traffic between platforms. Suppose the organization uses up its share of time to compile JSON output schemas. Through the Claude API, that arrives as the expected 429. The identical shortage arrives as a 529 when the platform is Amazon Bedrock or Vertex AI. In both cases, retrying later or sending fewer different schemas is the remedy.